A patient advocate has been invited to comment on a study draft, and the pages about design and analysis use initials he has never seen written out. The clinical trial protocol skill, published in Anthropic's life-sciences repository on GitHub, gives full forms for such terms in the example list for Section 10.14 (Abbreviations).

ANCOVA is expanded as Analysis of Covariance, and MMRM as Mixed Model for Repeated Measures. ITT is Intent-to-Treat, while PP is Per-Protocol. HR means Hazard Ratio, OR means Odds Ratio, and CI means Confidence Interval. PRO stands for Patient-Reported Outcome, and SoA for Schedule of Activities.

The skill presents these as examples for Claude to build on in Step 4. The finished list is meant to be specific to the protocol and to cover every abbreviation it uses, which gives the advocate one alphabetical place to look.